**Keeping the summary when a long conversation is condensed**

Gabriel uses a TypeScript Agent SDK agent to edit a long novel manuscript. When the conversation gets condensed, he wants to read the resulting summary and see whether the step was manual or automatic.

Two hook events surround compaction, the SDK's name for that step. `PreCompactHookInput` and `PostCompactHookInput` both carry a `trigger` of `"manual"` or `"auto"`. The `PreCompact` input adds `custom_instructions`, which is a string or `null`. The `PostCompact` input adds `compact_summary`, a string.

```typescript
function watchCompaction(input: HookInput) {
  if (input.hook_event_name === "PreCompact") {
    console.log(input.trigger, input.custom_instructions ?? "no instructions");
  } else if (input.hook_event_name === "PostCompact") {
    console.log(input.trigger, input.compact_summary);
  }
}
```

Gabriel saves the summary from `PostCompact`, because the `PreCompact` input has no `compact_summary` field. The instructions, in turn, appear only on the `PreCompact` input.